# Reference: what a Claude API response does and does not tell you about eligibility

Whether a request succeeds and whether its data is covered by a data handling arrangement are separate questions on the Claude API. The four cases below involve Legacy ZDR (legacy zero data retention), EFS ZDR (Enterprise Frontier Safeguards, in beta) and HIPAA readiness.

**Case 1: success, on a feature marked "No" for Legacy ZDR.** This is the default, since nothing blocks the request unless the feature eligibility table says otherwise. Such features are fundamentally stateful: jobs are stored by the Batch API, files by the Files API, and code execution runs in persistent containers. That specific data is now outside your Legacy ZDR arrangement and follows the feature's documented policy.

**Case 2: success, on a feature that isn't HIPAA eligible.** The feature is still outside HIPAA readiness. Protected health information (PHI) must not go through it, and the same holds when the request returns a `400` error.

**Case 3: `400` `thread_unsupported_request`.** Under Legacy ZDR and EFS ZDR, the API blocks some `/v1/messages` requests that include `thread`, the message threads parameter. Remove `thread` and send the full conversation. Using message threads has no effect on your use of other ZDR-eligible features.

**Case 4: `400` on a workload that has nothing to do with HIPAA.** Check which organization it runs in. Enforcement of HIPAA readiness applies to the entire organization, so non-HIPAA workloads there might get this error. Move them to a separate organization.